**Can the Claude API tell the SDK how long to hold off before trying again, or is the delay purely client-side?**

The API can set it. When a failed response has a `retry-after` header, the SDK waits as long as that header says. When the header is missing, the SDK picks the delay itself using exponential backoff, in which waits grow from one attempt to the next, ranging from 0.5 to 8 seconds.

If you call the API without an SDK, this logic is yours to write. Follow `x-should-retry` (`true` or `false`), which says whether to retry, and follow `retry-after` for how long to wait. Add backoff for responses that give no wait time, and set a retry limit so that attempts end.